Priya, a freelance developer, is contributing a helper to Anthropic's Python SDK. Her helper should try again when a call fails for a passing reason. In testing, she misspells an attribute name, and the loop keeps repeating the broken line instead of showing her the bug.

Her loop catches `Exception`, which is the pattern that the `CLAUDE.md` contributor guide in the anthropics/anthropic-sdk-python repository tells contributors to avoid. Catching `Exception` also retries programming errors such as her typo. The guide says that retry loops in helpers catch `TRANSIENT_ERRORS`, which comes from `lib/_retry.py`. Priya replaces `except Exception:` with `except TRANSIENT_ERRORS:`. The loop then retries only the errors that the constant covers, and a mistake in the code is no longer retried along with them.